Identifying a person and adding data to their record, a step known as enrichment, are tasks with their own tools in a B2B data plugin for Claude. The identification tool is `crustdata_person_identify`. Four more have "enrich" in their names: `crustdata_github_enrich`, `crustdata_batch_person_contact_enrich`, `crustdata_people_contact_enrich` and `crustdata_people_enrich_v2`. They appear in the tool list of the Crustdata plugin in the Claude marketplace.